`list`, `retrieve`, `archive` and `delete` are the Python SDK methods for managing existing Claude Managed Agents (beta) environments, which are the sandbox configurations that sessions run on. The last three take an environment ID:

```python
environments = client.beta.environments.list()
env = client.beta.environments.retrieve(environment.id)
client.beta.environments.archive(environment.id)
client.beta.environments.delete(environment.id)
```

After `archive`, the environment is read-only and cannot be used for new sessions, whereas `delete` removes it.